Halfway through drafting a support ticket, the founder of a candle-subscription shop rereads the two warnings that interrupted registration. He wants Claude to write scent descriptions, billed through AWS.

Neither message from Claude Platform on AWS sign-up needs a ticket, because each clears with one click.

The banner "Sign-up failed: Failed to enable OutboundWebIdentityFederation" can appear on first submit in the AWS Console. The IAM enablement behind it can take a moment to take effect, so he clicks **Continue** again.

The page "Signed in as a different account" can appear later, after he follows the setup link emailed to the organization owner's address. Clicking **Log out and continue** makes the page reauthenticate him with the email address he entered. From there he fills in the organization details form and clicks **Complete setup**.